**We're winding down a project and I assumed I'd just delete its workspace from Python. I can't find the delete method in the Anthropic SDK, though. Am I missing it?**

You aren't. In the Anthropic Python SDK, the `client.organization.workspaces` resource has `create`, `retrieve`, `update`, `list` and `archive`, with no `delete` among them. The call to look at is `client.organization.workspaces.archive(workspace_id)`, which archives the workspace.

```python
# client is an Anthropic Python SDK client
workspace = client.organization.workspaces.archive(workspace_id)
```

Archiving is a POST, not a DELETE. The request goes to POST /v1/organizations/workspaces/{workspace_id}/archive, and the return value is the `Workspace` itself, the same type that `retrieve` gives you.